**Does self-hosted Claude Managed Agents have anything built in that looks over what our agents did in their sessions and points out problems?**

Yes, a feature called risk detection. You turn it on in the console on your own server and pick which agents it covers. Each check reviews the sessions of those agents, and the **Risk detection** page then lists one row for each risk and agent, with high risk first.

Know where the data and the cost go before enabling it. A check sends the content of recent sessions to your inference provider, and those calls are billed to you. The server's inference credential must be able to call Claude Haiku 5.5 (`claude-haiku-5-5`), and setup requires the `admin` role.